Organization webhooks on Claude Platform have their own sign-in procedure. It differs from the standard admin sign-in of the `ant` CLI, which obtains an access token with the `org:admin` scope for the Admin API:

```bash
ant auth login --profile admin --admin
```

That command is the route for interactive organization management, such as working with members, invites and workspaces. For webhooks at the organization level, follow the instructions titled "Sign in for organization webhooks".